**Q: `anthropic_beta_bedrock_agents` needs no arguments at all, right?**

Correct. In the Anthropic Terraform provider, which is in public beta, every argument of the `anthropic_beta_bedrock_agents` data source is optional, so an empty block is valid:

```hcl
data "anthropic_beta_bedrock_agents" "all" {}
```

There are five arguments you can add when you need them. `betas` supplies extra values for the `anthropic-beta` header. `created_at_gte` and `created_at_lte` bound the agents' creation time. `include_archived` brings archived agents into the results, and `max_items` caps how many items are fetched. With none of them set, archived agents are left out, because `include_archived` defaults to false, and all remaining items are fetched, because `max_items` is unset.